The QuickBooks P&L (profit and loss) summary can report expenses as zero even when real expense rows exist, according to the cash-flow-snapshot skill in Anthropic's Small Business plugin. The skill lists this among the traps in QuickBooks summary objects. Its direction to Claude is to sum the rows or use the detail call, and to read `../../shared/quickbooks-report-traps.md` before quoting any summary total.